A backend engineer at a fitness-coaching app has read about caching, batching and effort for the Claude API, but she learns best by running something. She would like to see a full cost-reduction pass executed from start to finish before attempting one on her own service.

Anthropic's cookbook "Cost optimization on the Claude API" meets that need. It is a runnable, end-to-end worked example of the cost-optimization workflow, available at:

```
https://platform.claude.com/cookbook/cost-optimization-cost-optimization
```

It is one of two published Anthropic sources behind the workflow's measured results, alongside the platform guide "Optimizing for cost and intelligence". One caution applies when borrowing from it: its client-side prune recipes, which trim earlier conversation content, do not account for Anthropic's Preserved thinking page, which governs which history edits are valid.